**Finding out whose Claude Academy enrollment it is**

To match a Claude Academy enrollment to a person, code needs the member's tagged ID, which starts with `user_`, or their email address, which comes back null when no verified one exists. The two values are `user_id` and `email_address`, and they belong to the `user_actor` type. Since more types can be added, code should confirm the `type` first. All of this sits in the `actor` field of List Academy Enrollments results in the Claude API (Claude Enterprise only, no HIPAA readiness, Admin API key scoped `read:academy`).

```json
"actor": {
  "type": "user_actor",
  "user_id": "user_01WxYzAbCdEfGhJkMnPqRsTu",
  "email_address": null
}
```